Kenji maintains his company's LLM gateway and had already configured it to pass along the extra content that Claude Desktop sends in Auto mode. He was about to write a separate rule for people in the Claude tab who work in **Manual** mode, guessing that their requests would be slimmer.

Those requests aren't slimmer. In Claude Desktop 19.28495.1 or later, a Claude tab session in **Manual** mode asks the model provider for a safety review, and every request of such a session carries the same parts as an Auto mode request. The gateway receives the same details of the session as well. Kenji can plan for **Manual** mode traffic from the Claude tab to contain what he already sees for Auto mode, even where `autoModeEnabled` is `false`. Code sessions in **Manual** mode don't ask for a review of shell commands.